If a color in a custom Claude Code theme has no effect, check its spelling and format, because an invalid color value or an unknown token name is ignored. Valid values are hex colors written `#rgb` or `#rrggbb`, `rgb(r,g,b)`, `ansi256(n)`, or a standard ANSI color name (there are 16, including `cyanBright` and `red`) written `ansi:<name>`. These values belong in the theme file's `overrides` object.

```json
{
  "overrides": {
    "success": "ansi:cyanBright"
  }
}
```